**List Telemetry Destinations (Claude API)**

List Telemetry Destinations is the Claude API endpoint that returns the OpenTelemetry destinations registered for an organization:

```
GET /v1/organizations/telemetry_destinations
```

Results are ordered newest first. The endpoint can optionally narrow its answer to only the destinations that cover given workspaces. It shares its path with the endpoint that creates a destination, and the two differ by method: `GET` lists and `POST` registers.